Changing data and drawing data are different jobs in the email-agent demo from the anthropics/claude-agent-sdk-demos repository. When the data behind a piece of UI has to change, an action or a listener updates the state. When the data has to appear on screen, a component visualizes it. This split of state management (data) from rendering (presentation) is the design of the demo's UI State and Components System.